# How to hand Claude Tag a task in Slack and follow its progress

Claude Tag is Claude working in Slack channels. These steps take a request from the first message to a status check, and anyone in the channel can follow them.

1. **Write the tag and the need together.** Type `@Claude` in a Slack message and say what you want in that same message. The need can be a question to answer, a task to run, or a problem to dig into:

   ```
   @Claude where are we on launch prep? Pull together what's still open from this channel.
   ```

2. **Look at the bottom of the thread.** A working indicator there confirms that Claude picked the message up. Its appearance depends on where you asked. In a channel thread it carries a **Stop** button. In a DM it reads "is thinking…", and no **Stop** button is offered.

3. **Expect a reply or a checklist, depending on the size of the ask.** A question or a one-off request is answered with a direct reply. A longer task gets a checklist of progress instead, with entries such as "Read 14 open threads" and "Drafted the status summary" marked as done.

4. **Read silence as work.** Claude may acknowledge the request and then post nothing for several minutes. During that stretch, the working indicator and the checklist are the places that show progress.

5. **Check in from the same thread.** Claude reads new replies while it works, so a short reply is sufficient:

   ```
   how's it going?
   ```